**Managed settings as the home for ignored repository sandbox entries**

Managed settings are where a repository's sandbox entry should move when the repository needs it and Claude Code ignores it. On v2.1.285 or later, Claude Code skips some entries that loosen Bash sandboxing in `.claude/settings.json` and `.claude/settings.local.json` if managed settings set `sandbox.enabled` to `true` along with `sandbox.network.allowManagedDomainsOnly` set to `true` or `sandbox.allowUnsandboxedCommands` set to `false`. Administrators should know that developers might get no notice that an entry was ignored.